**Q: Zoom Video SDK WinForms wrapper: how is the class declared, and where do the native pointers live?**

The C++/CLI wrapper, which bridges C# WinForms code to the native C++ Zoom Video SDK, is a managed class declared as `public ref class ZoomSDKManager`. Native types are hidden behind private `void*` members. `m_pVideoSDK` holds the SDK, and `m_pSessionHandler` holds the native callback handler. The header `ZoomSDKManager.h`, as shown in the Zoom plugin's Windows UI integration guide in the anthropics/knowledge-work-plugins repository, begins like this:

```cpp
// ZoomSDKManager.h (C++/CLI)
public ref class ZoomSDKManager {
private:
    void* m_pVideoSDK;              // Hide native types
    void* m_pSessionHandler;        // Native callback handler
```

The public part of the class then offers managed events and methods for C# to use.